**Fact-checking a report with parallel subagents**

Checking a report's claims against source documents can be split among subagents working in parallel, some in a verifier role and others in a skeptic role. With the Claude Agent SDK, a developer starts that arrangement by triggering a dynamic workflow. A worked example of this fact-checking setup was added to the Claude Cookbook in July 2026 as the recipe "Orchestrate subagents at scale with dynamic workflows."